An OIDC federation issuer's token-signing keys typically come from one of three places: the issuer's OIDC discovery document, a fixed JWKS URL, or keys handed over directly when the issuer was registered. The Claude API's compliance activities feed (`GET /v1/compliance/activities`) labels these "discovery", "explicit_url" and "inline" respectively. A source it doesn't recognize is written into the record exactly as given, so other strings can appear. The value sits in the `jwks_source` field of the `platform_federation_issuer_created` activity, which logs the issuer's creation.